# Support reply: a floor-plan photo that blocks a late result

Thanks for sending the failing request. Your app uses async tools on the Claude Messages API: Claude called your `estimate_materials` tool, you answered with a running result, and you now deliver the finished estimate as a late result, meaning a further `tool_result` block for a call that began as running. While the estimate was being computed, your customer uploaded a floor-plan photo, and your code appended it as its own `user` message, followed by another `user` message that starts with the late result.

You asked why you get `` `tool_result` blocks must come before other content `` when nothing precedes the result inside its message. The API merges `user` messages that follow one another, so the photo ends up ahead of the result. Putting user text or an image in a separate message just before the result never avoids this error.

The remedy depends on where the offending content lives:

- If it shares a `user` message with the late result, move that message's `tool_result` blocks in front of it.
- If it has a `user` message to itself directly before the late result, move it after the results or drop it.

Yours is the second case, so you have both choices. Dropping the photo message clears the error, which suits an upload made by mistake. Your customer wants Claude to consider this floor plan, though, so keep it and relocate it: send the `tool_result` block first and the image after it. The same placement applies to any caption the customer typed, and to every future turn in which user input travels together with a late result.